**Limits of `CLAUDE_CODE_MCP_STARTUP_WAIT_MS`**

`CLAUDE_CODE_MCP_STARTUP_WAIT_MS` (Claude Code v2.1.274 or later) sets the Claude Agent SDK's first-turn wait for MCP servers, but three waits hold at any value, `0` included:

- The server that provides the `permissionPromptToolName` tool gets up to `MCP_TIMEOUT`, which is 30 seconds by default.
- An in-process SDK server gets up to `MCP_TIMEOUT` per connect attempt.
- A named server that is still connecting, meaning one whose tools are listed in `allowedTools` or a `permissions.allow` rule or that a qualifying `mcp_tool` hook calls, gets at least up to 2 seconds. Values under `2000` don't shorten it.